**The name `oauth_exchange` suggests I need an OAuth token endpoint. Is that true for self-hosted Claude Managed Agents if our own service already issues what the gateway accepts?**

You can skip the exchange. With `inference.provider: gateway` and `inference.credentials.supplier: oauth_exchange`, the server requires `inference.credentials.assertion.url`, the URL of an HTTP callback that returns a signed assertion. It also requires `inference.credentials.assertion.auth.type`, which says how the server authenticates to that callback.

The settings under `inference.credentials.exchange` are optional as a group. Leave them out, and the server sends the model gateway what the callback returns. That fits your case. Add the group when the assertion has to be traded for a token at an OAuth token endpoint.